**Q: My Linked billing token refresh timed out and I never saw the response. Safe to resend the same refresh token?**

Only once, and only quickly. In Linked billing (Claude Platform OAuth beta), each refresh token is single-use, with one exception: a single repeat within 30 seconds, meant for recovering an answer you lost. If the token is sent again more than 30 seconds after its first use, the customer's connection, the record tying their Claude organization to your user profile, ends, and you have to link them again.

Blind retries after a failed refresh are risky for this reason. Some retries end the connection, and some failures mean you should pause refreshes for every customer, so identify the failure before resending.